**Does each extra `cache_control` marker in a Claude request get its own search range, or do they all share one?**

Each gets its own. In Claude prompt caching, every breakpoint opens a separate lookback window of 20 blocks, within which the system searches for an existing cache entry. Take a 35-block request whose most recent entry sits at block 15: the final breakpoint's window covers blocks 35 through 16 and misses, while a second breakpoint at block 15 starts a new window that reaches the entry. One limitation applies. A window can only find what earlier requests already wrote, so add the second breakpoint near that position from the start, letting a write accumulate there before you depend on it. A request can hold up to 4 breakpoints.